The head of innovation at a retail bank wants AI agents running in live service and is looking for a firm whose staff know banking as well as AI. He also wants to know whether a candidate brings its own platform.

10Clouds Financial Institutions, a Select partner in the Claude Service partners directory, answers both points in its entry. It calls itself an enterprise AI company that helps financial institutions and e-commerce organizations deploy Claude-powered solutions in production. It says it does this through its proprietary AIConsole platform and a team of 100+ AI, banking and technology experts. The solutions it names are AI agents, AI workflows and agentic commerce, launched at scale.

For his notes, the platform is AIConsole and the team size is 100+, both as stated by 10Clouds Financial Institutions. The entry is at claude.com/marketplace/service-partners.